`memory_precondition_failed_error` comes back from the Claude API with status `409` when the `content_sha256` precondition on `client.beta.memory_stores.memories.update` (Python SDK) does not match. That precondition is a hash check that guards writes to a memory, a text file in a Managed Agents memory store (public beta), against concurrent writers. The fix is to re-read the memory and retry against the fresh state.